Two companies each want to drop the encryption key they gave to Claude. The one on Claude Platform can set up a new workspace that has another key, or none, and send its traffic there, though the original workspace keeps its key. The one on Claude Enterprise has no such option within its organization. Both run into the same rule of customer-managed encryption keys (CMEK): no workspace or organization can swap its key or return to having no key.